The Leadership/Board summary, defined by the internal-investigation skill in Anthropic's employment-legal plugin (claude-for-legal repository), supports a governance decision. It states the allegation and scope in one paragraph, gives key findings, describes business impact or exposure at a high level with no specific legal analysis, and says what the company is doing about it. It carries the plugin's work-product header, which comes from `## Outputs` in the plugin's CLAUDE.md and differs by the user's role.